**Q: I'm new to AI governance and keep seeing KPMG mention "Trusted AI." What does that actually involve?**

Trusted AI is the name of a KPMG framework that Todd Lohr, KPMG US Vice Chair and Head of Client Technology & Innovation, called foundational to how the firm innovates. Speaking to Anthropic in an interview dated November 23, 2026, he listed four things it includes: rigorous testing, ongoing monitoring, human oversight, and independent assurance. Their aim, according to Lohr, is to help ensure AI systems remain transparent, reliable, and aligned to their intended purpose. He connected the framework to KPMG's responsibility as a professional services firm to help organizations realize AI's value safely and securely.